Librarians at a university rely on agents to chase interlibrary loan requests, and each request must eventually be marked done. The developer closes requests only when a notification comes in. A handful stay open for weeks although their sessions ended long ago.

Claude Managed Agents webhooks are not a durable log, and an event can be missed permanently in three ways:

1. No endpoint was subscribed to its type when it was emitted, and subscribing later does not backfill.
2. The endpoint was disabled at the time, and re-enabling it replays nothing.
3. The last of up to three delivery attempts failed, so the event was dropped with no signal.

Code that must observe every transition should reconcile by listing or fetching the resource. A periodic job can fetch the session behind every open request with the Python SDK:

```python
session = client.beta.sessions.retrieve(session_id)
```